**Per-request capability declaration in MCP**

What a client declared on an earlier request tells a Model Context Protocol (MCP) 2026-07-28 server nothing it may use on the current one, because servers MUST NOT infer client capabilities from prior requests. A single declaration at initialization is not how this version works. Each request states the client's capabilities in its own `_meta` metadata, and a client that supports no optional capabilities still sends the declaration, using the empty object `{}` as its value. The required key for it is `"io.modelcontextprotocol/clientCapabilities"`.